**I found the fallback middleware. What's `BetaFallbackState`?**

*Setting up client-side refusal fallback with Claude's Go SDK, and there seems to be a second thing next to the middleware.*

That is the other half of the setup. Client-side refusal fallback, meant for platforms where the server-side `Fallbacks` parameter isn't documented, has two parts from `lib/betafallback`:

```go
// 1. The middleware
option.WithMiddleware(betafallback.BetaRefusalFallbackMiddleware(...))

// 2. Per-conversation state
betafallback.WithBetaFallbackState(&betafallback.BetaFallbackState{})
```

The state is scoped to a conversation, so each conversation gets its own `BetaFallbackState`. The middleware has a placement rule when your client uses a `bedrock.With...` or `vertex.With...` option: pass it to `anthropic.NewClient` ahead of that option. After the option, or on a single call, it silently does nothing.